**Q: As far as I understand, TinyFish only does one-off lookups, so it can't keep watching a product page for a price drop. Correct?**

That's mistaken. The TinyFish plugin for Claude includes `tinyfish-monitor`, a component built around TinyFish Monitors. It does two kinds of ongoing watching: it monitors changes on any web page, and it tracks a topic across the web over time. For your case, you would set up a recurring monitor on the product page's URL. The TinyFish listing in the Claude marketplace gives price tracking, a price drop and availability as uses for such a recurring monitor.